**Q: Building a usage dashboard for our Claude API agent. Can I break tool calls down by who made them, and by code execution version too?**

The first breakdown is available from the response. A `tool_use` block includes a `caller` field that identifies which caller invoked the tool, which lets you separate calls made from the code execution sandbox from calls the model made directly.

The version breakdown can't come from that field. Response blocks always tag a code execution caller as `code_execution_20260120`, even when the request declared `code_execution_20260521`. A dashboard filter that looks for `code_execution_20260521` in the caller tag would never match. If you need the version as a dimension, record the tool `type` from your own request and join it to the response data.